**Five mistaken beliefs about workspace controls on Claude Platform**

Workspaces split an organization's Claude API usage into projects, environments or teams. These beliefs about them are wrong.

**"A busy workspace can be granted more than the organization has."** Workspace spend and rate limits work in one direction only. They can hold a workspace under the organization's limits and cannot lift those limits.

**"A workspace with no limits is unlimited."** Its limits match the organization's until someone sets them.

**"The Rate Limits API accepted my higher number, so it is in force."** A workspace rate limit above the organization's is stored, yet enforcement uses whichever of the two is lower. The same ceiling governs totals: organization-wide limits always apply, however large the sum of the workspace limits.

**"Any default workspace can have a spend limit."** The default workspace is the one that every organization has. On Claude Models on Google Cloud (Anthropic managed) and Claude Platform on AWS, spend limits are not available for it.

**"Requests in the default workspace have no workspace ID header."** The `anthropic-workspace-id` response header reports the `wrkspc_`-prefixed ID of whichever workspace the API key or access token resolved to, and that includes the default one. The header goes missing for other reasons: the credential resolves to no workspace, as with Admin API requests, or the request fails before authentication completes, as with a 401 error.